An employment lawyer at a grocery chain is busy with other matters for weeks at a time. She worries that a deadline on an employee's medical or military leave will pass while her attention is elsewhere.

The Employment Counsel Plugin (`employment-legal`), in Anthropic's anthropics/claude-for-legal repository, separates two kinds of help. Interactive skills run when a user invokes them, for working a matter. Scheduled agents run on a schedule, for "what moves while you're not looking," as the README puts it.

Her concern falls to the scheduled leave-tracker agent, whose default cadence is weekly, on Monday. It watches open leaves that carry hard legal deadlines: FMLA, state equivalents such as CA CFRA and NY PFL, USERRA, and ADA leave as accommodation. The agent fires decision-point alerts before deadlines are missed, so she does not have to start the check herself.